Keiko, a hobbyist game designer, has been chatting with Claude inside Quora's Poe to brainstorm board-game rules. Now she wants that account removed. She read about a "Delete Account" button under Claude's Settings > Account page and assumed it was the place to go.

Her situation calls for a different route. A person who accesses Claude through a third-party service, such as Quora's Poe or Slack, needs to request account deletion through that third-party service provider. For Keiko, the request goes to Poe's provider. Someone reaching Claude through Slack would likewise make the request through Slack.

The question to ask is where Claude is being accessed. For a Claude Free, Pro or Max account used directly, deletion happens in Claude's own settings. When another company's service is the way in, that provider is the one to ask.